**`DEV_JWKS_PATH`**

`DEV_JWKS_PATH` is an environment variable for the Claude in Office Python bootstrap reference server in Anthropic's anthropics/financial-services repository. Setting it lets the server trust a self-issued signing key instead of Microsoft's. When it is set, the server refuses to start unless bound to `127.0.0.1`. The README warns: "**Never** set it in a deployed environment."

```bash
DEV_JWKS_PATH=dev_jwks.json python app.py &
```